The founder of a subtitle-translation service watches the monthly model bill climb and wants a lower rate without leaving the Fable line. The service runs on Claude Fable 5.1, which costs $10 USD per million input tokens and $50 USD per million output tokens.

Claude Fable 5.2 is cheaper on both sides: $8 USD per million input tokens and $40 USD per million output tokens. For a month with 100 million input tokens and 20 million output tokens at those rates, Claude Fable 5.1 comes to $2,000, while the same token counts on Claude Fable 5.2 come to $1,600. That comparison assumes identical token counts on both models.

To get the lower price, change the model ID in Messages API requests from `claude-fable-5-1` to `claude-fable-5-2`. The migration is mostly drop-in, though its breaking changes should be reviewed first.